**OAuth token refresh for auto mode classifier requests**

Auto mode in Claude Code sends classifier requests to a model that decides on actions. If such a request fails because your OAuth token expired or was rotated by another session, Claude Code refreshes the token and retries the request once. A routine token expiry therefore doesn't surface as the "temporarily unavailable" message. Before v2.1.216, an expired or rotated token failed each classifier request, and auto mode denied every checked action with that message until the token was refreshed.